A pharmacology student expected her molecule to have a single partner protein, but the binding data point to several. She worries that a messy answer is no answer.

A steroid receptor study, one of the historical examples in the Adversity Response Planning skill of Anthropic's Bio-Research plugin, followed the same course. As the skill tells it, the plan was to identify the one receptor for a steroid. The steroid instead bound multiple receptors at different affinities. The upgrade was to reframe the question: how does a finite receptor pool sense infinite lipids? The result was a combinatorial sensing model, which the skill likens to piano chords. It calls this more interesting than "receptor X binds steroid Y". The example gives the student a specific move to consider, which is to change the question so that it fits what the data show.